**The terms for an individual subscriber of the Claude Science desktop app**

A freelance science writer pays for her own Pro plan. Curious about what she agreed to when she used Anthropic's research desktop app, she has been reading a contract link forwarded by a friend whose employer has an Enterprise plan.

That link probably points to a different document than hers. For Pro and Max users, use of the Claude Science desktop app was subject to Anthropic's Consumer Terms of Service, at https://www.anthropic.com/legal/consumer-terms. Her friend's use, like that of all Team and Enterprise users, fell under the Commercial Terms.

The writer should therefore read the Consumer Terms of Service to see what governed her use of the app. The standalone app itself has closed: access ended on December 16, 2026 (January 8, 2027 for Enterprise), and Claude Science is now in Claude.